**Which Anthropic SDKs write the Managed Agents namespaces in plain lowercase with dots?**

Three of them use an identical spelling: Python, TypeScript and Ruby. In each, the beta Managed Agents support has one namespace for agents and another for sessions, both directly under `client.beta`:

```
client.beta.agents
client.beta.sessions
```

The other languages adapt the path to their own conventions. Go writes `client.Beta.Agents`, PHP writes `$client->beta->agents`, and Java and Rust call methods, as in `client.beta().agents()`. The shared spelling covers the namespace names, so look up method signatures and parameter shapes in the repository for your language: `anthropic-sdk-python`, `anthropic-sdk-typescript` or `anthropic-sdk-ruby`.